**Q: I've written a set of tools for my Claude agent and want to test how well they hold up under agent use. Has Anthropic published a harness or example for evaluating tools?**

Anthropic published a recipe called "Tool evaluation" in September 2025. It's in the Claude Cookbook at platform.claude.com/cookbook, under the Evals category. The recipe runs agent evaluations on tools, and it runs them in parallel and independently. The evaluations are driven from evaluation task files, so the tasks that exercise your tools are defined in files. For checking tools that you've written for an agent, this is the cookbook entry that targets the job directly.